Minutes after setting up trace export for her startup, Yuki wants to know whether anything has reached the collector yet. The status fields she looks at are all empty, and she is unsure whether that is good or bad.

She is reading `delivery_health.traces`, a read-only block of the `anthropic_telemetry_destination` resource in the Anthropic Terraform provider. It reports the most recent results of the deliveries of spans to the destination in three fields. `last_error` describes the most recent failed delivery, `last_error_at` gives the time of that failure, and `last_success_at` gives the time of the most recent successful delivery.

`last_error` and `last_error_at` are null until a delivery first fails, and `last_success_at` is null until a delivery first succeeds. Three null values therefore mean that no delivery has failed or succeeded yet.